**`rejected`: the usual status after a decline**

`rejected` is what `programs.efs` normally reads once Anthropic declines a user profile that was marked as eligible for Enterprise Frontier Safeguards (EFS). A `null` in that status field doesn't say whether a decline happened. When a marked customer still shows `null` after you have retrieved the profile again and confirmed the mark, take the case to your Anthropic account team.